Filtering thinking blocks before handing a conversation to another Claude model is unnecessary, since the Claude API omits unreadable blocks on its own. It also does damage. A harness that deletes them at the switch, or reconstructs history from each model's view, has edited the conversation and broken the preserved-thinking prefix check, which requires earlier content to be unchanged. When the original model takes over again, that reasoning cannot be recovered. If the deleted blocks came from the middle of the history, the break is labeled `predecessor_missing`.